The escalation-flagger skill in Anthropic's commercial-legal plugin (anthropics/claude-for-legal) gets its escalation matrix from the `## Escalation` section of the team's practice profile, a file stored at `~/.claude/plugins/config/claude-for-legal/commercial-legal/CLAUDE.md`. If that section is missing or vague, the skill directs Claude to say so. The plugin's cold-start interview, which writes the practice profile on first use, should have captured the escalation rules, and if it didn't, the profile needs editing.